# Decision Guide: Choosing `model` for a Claude Code Slash Command

The `model` field in a slash command's YAML frontmatter names the Claude model that executes the command. It is an optional string that accepts `sonnet`, `opus` or `haiku`. The recommendations below come from frontmatter-reference.md, the file that specifies slash command frontmatter fields in the command-development skill of the plugin-dev plugin (GitHub repository anthropics/claude-plugins-official).

**Is there a specific need for a particular model?** If not, leave the field out. The command then inherits the model from the conversation, and omitting it is the reference's first best practice.

**Is the command simple, formulaic, low in complexity, invoked often or required to run fast?** The reference recommends `haiku`, and it suggests using `haiku` for speed when possible.

```yaml
---
description: Format code file
model: haiku
---
```

**Is it a standard command that needs a balance of speed and quality?** The recommendation is `sonnet`, which the reference assigns to the most common use cases.

```yaml
---
description: Review code changes
model: sonnet
---
```

**Does it involve complex analysis, architectural decisions, deep code understanding or a critical task?** Use `opus`, which the reference says to reserve for genuinely complex tasks.

```yaml
---
description: Analyze system architecture
model: opus
---
```

**Still unsure?** The reference advises testing the command with different models to find the right balance.